# Design note: an audit log built as a Claude Code mod

**Aim.** Record each tool call and each file that a mod writes, using an organization's own mod, a plugin that runs JavaScript inside Claude Code.

**Position.** The mod goes in the managed `prependPlugins` list. A prepended mod gets an event before any user's mod and sees the result after them. It could change the event, refuse it, or skip the users' mods, but the audit hooks only log and call `next(e)`. Running first means the log captures what was requested, before a user's mod alters it. On v2.1.323 or later, check that hooks still reach other mods' controls and drawings; a `ui.focus` hook needs a wider matcher to receive their `$.ui.focus` calls.

**Hooks.**

```javascript
export function register(on) {
  on('tool.call', async ($, e, next) => {
    $.ui.log('audit tool.call ' + e.tool, { to: 'debug' })
    return next(e)
  })

  on('fs.write', async ($, e, next) => {
    $.ui.log('audit fs.write by ' + next.origin.plugin + ' ' + JSON.stringify(e.path), { to: 'debug' })
    return next(e)
  })
}
```

**Line format.** The hooks produce lines such as `audit tool.call Bash` and `audit fs.write by reader "/tmp/notes.md"`. The writing mod chooses the path, so the mod's name comes first and the path is quoted. A crafted path therefore can't pass for another field of the line.

**Destination.** These lines go to the debug log. To deliver them elsewhere, call `$.http.fetch` from the same `tool.call` and `fs.write` hooks.

**Constraint on later work.** If the mod ever gains an `http.fetch` hook that denies calls, it must spare Claude Code's own model requests, which fail with a 403 when denied. The hook and any `.catch` handler on it should return `next(e)` when `next.origin.plugin` is `engine` and `next.origin.tier` is `core`.